**To be safe, can I pass every event type I know into `event_deltas[]` on a Managed Agents stream and let the server ignore the ones it doesn't support?**

That request will fail, because unsupported values aren't ignored. On Claude Managed Agents (beta) streams, `event_deltas[]` selects which events get live previews, meaning early signals sent while the model is still generating. Exactly two values are accepted: `agent.message` and `agent.thinking`. Any other value, for example `agent.tool_result` or `session.status_idle`, returns a 400.

There is a size limit as well: a request with more than 100 values also returns a 400. A request for both supported types needs just two entries:

```
GET /v1/sessions/{id}/events/stream?event_deltas[]=agent.message&event_deltas[]=agent.thinking
```